Blame is bouncing between the network team and the application team at a courier-locker startup: Claude can't fetch locker status, and neither side knows how far the request got. The `mcp-proxy` log of a Claude Enterprise MCP tunnel locates the failure by its messages. On Docker Compose, run this in the deployment directory:

```bash
docker compose logs --since 15m mcp-proxy
```

* `tls handshake failed` or `refused inner TLS handshake` means the TLS handshake between Anthropic and the proxy failed.
* A proxy error, a group that covers `421` and redirects, belongs to the routing step toward the MCP server.
* `request completed` also belongs to routing and carries the locker server's own status.

When neither this log nor the `tunnel-client` log shows anything for the request, the next work is the organization, certificate, and route checks. These steps apply to a research preview tunnel only on release 3.0.0 or later.